**What values can `thinking` take on Claude Sonnet 5.6? I'd like to cap it with a token budget.**

A budget isn't available. Claude Sonnet 5.6 takes only adaptive thinking, the mode where the model itself decides when to think and how much. On the Messages API that leaves you two valid forms: omit the `thinking` field altogether (it's spelled `Thinking` in the C# and Go SDKs), or send it with the type `"adaptive"`. Switching thinking off isn't possible either. To influence the amount of thinking, set an effort level in `output_config`, as in this Python call:

```python
client = anthropic.Anthropic()

client.messages.create(
    model="claude-sonnet-5-6",
    max_tokens=16000,
    thinking={"type": "adaptive"},
    output_config={"effort": "medium"},
    messages=[{"role": "user", "content": "..."}],
)
```